**Q: How does the playbook's production-gate.sh decide to block?**

In Anthropic's AI-native SDLC playbook, production-gate.sh is a Claude Code hook that runs before Bash commands:

```bash
#!/bin/bash
# Production deploys require a named release authorization
shopt -s nocasematch
if ! cmd=$(jq -er '.tool_input.command'); then
   echo "The release gate couldn't read the command. Is jq installed?" >&2
   exit 2
fi
if [[ "$cmd" == *"deploy"* && "$cmd" == *"production"* ]]; then
   if [ -z "$RELEASE_APPROVAL" ]; then
     echo "Production deploys need a release authorization." >&2
     exit 2 # exit 2 blocks the action; the message goes to Claude
   fi
fi
exit 0
```

It reads the command with `jq -er '.tool_input.command'` and exits 2 in two cases: when it can't read the command, or when the command contains both "deploy" and "production", in any letter case, while RELEASE_APPROVAL is empty. Everything else exits 0. Exit code 2 blocks the action, and the message written to stderr goes to Claude.